**Q: New admin here. If the Claude for M365 manifest says one AWS region and a user's Entra attribute says another, which wins? Do I need a manifest per team?**

The attribute wins. At load, the add-in resolves configuration from three sources in this order of precedence:

1. A bootstrap endpoint, a service of yours that returns per-user configuration.
2. Microsoft Entra ID extension attributes, read at sign-in when the manifest sets `entra_sso=1`.
3. Manifest parameters.

Per-user values override the manifest defaults, so one deployed manifest can serve teams with different settings. With Anthropic's Entra application, attributes carry only eight connection keys, `aws_region` among them. A few keys, such as `entra_sso` and `graph_client_id`, can't be set by attributes or bootstrap responses and stay in the manifest.